Pulling data from research platforms, building financial models and formatting them to firm standards is work that can occupy analysts for days. An analyst who would rather review a model than construct one can hand the construction to Claude. Given the deal parameters and access to connected data platforms, Claude returns a working Excel file. The formulas stay in place, so the analyst checks the assumptions and changes them in the spreadsheet itself.